**Q: After upgrading, my agent on Sonnet 5 no longer has `TodoWrite`. Was it deleted?**

It still exists, but it is no longer included by default. Version 0.3.233 of the Claude Agent SDK for TypeScript removed the todo and task-tracking tools (`TaskCreate`, `TaskGet`, `TaskUpdate`, `TaskList` and `TodoWrite`) from the default tool surface on Opus 4.8, Sonnet 5, Fable 5, Mythos 5 and newer models.

Any one of three steps keeps them:

1. Name them in the `tools` option.
2. Reference them in `allowedTools`.
3. Set the environment variable:

```bash
export CLAUDE_CODE_ENABLE_TODO_TOOLS=1
```

The environment variable is the route that needs no change to your options.